**Design note: why a profile's origin matters in Claude Code**

Claude Code can authenticate with an Anthropic profile, a named credential configuration file. To find your profiles, look in the Anthropic configuration directory. Its default location is `%APPDATA%\Anthropic` on Windows and `~/.config/anthropic` on Linux and macOS.

*Origin sets the auth mode.* Running `ant auth login` with the `ant` CLI produces a `user_oauth` profile, and so does signing in to a Claude Console account without an API key. Setting up a profile for Workload Identity Federation (WIF) gives it the `oidc_federation` mode. These are the two modes that Claude Code uses.

*Naming a profile makes the mode irrelevant to rank.* When `ANTHROPIC_PROFILE` names a profile, Claude Code places it above a claude.ai login whether its mode is `user_oauth` or `oidc_federation`. A Console API key saved by `/login` still ranks higher than the named profile. The mode affects rank only for the active profile, meaning the one set by the `active_config` file or one named `default`: `oidc_federation` ranks above the login, and `user_oauth` ranks below a login that still works.

*The last sign-in decides how to retire an active profile.* The removal step matches the tool that signed in:

- A profile you last signed in to from Claude Code, using a Console account and no API key, is cleared with `/logout` at the Claude Code prompt.
- A profile you last signed in to with `ant auth login` is cleared with `ant auth logout` in your shell.
- Every other active profile is retired by moving its file out of `configs/` in the configuration directory.

To return to a claude.ai account afterward, restart Claude Code and run `/login`.